The design mock-up for a coffee roaster's Claude admin tool shows a trash bin: one button sends a conversation there, another brings it back. The developer goes looking for the two calls behind those buttons.

Neither call exists among the Compliance API session endpoints, which serve Claude Enterprise organizations. Both families are read-only: the local endpoints for sessions on users' machines and the remote endpoints for sessions in the cloud. A session of either kind cannot be deleted through them. Restoring is not offered either. After a remote session is deleted, the remote session endpoints stop returning it, and its transcript is not recoverable through the Compliance API.

What the tool can offer is its own saved copy. It reads transcripts ahead of time with a Compliance Access Key scoped `read:compliance_user_data`, and the "restore" button displays that stored version.